**Q: Timestamp format on List Code Artifacts in the Claude Compliance API: Unix seconds or strings?**

They are date-time strings. In Anthropic's example response for `GET /v1/compliance/apps/code/artifacts`, timestamps are in UTC (marked by the trailing `Z`) and have six fractional digits, so they carry microseconds. The Artifact's `updated_at`, its last update time, is `2025-03-14T09:05:17.456789Z`. The `created_at` of an entry in `versions`, the time when that version was published, is `2025-03-12T18:22:41.123456Z`.

Your parser should accept fractional seconds and also null, because both fields are nullable. `updated_at` is null for Artifacts published before the field was recorded. It also misses some changes: sharing or unsharing a folder, or moving an Artifact or folder, can change `read_mode` (who can view the Artifact) without changing `updated_at`.